Adding a config field before the Claude for Office add-in supports it does no harm, since keys the add-in doesn't recognize are ignored and start working when a build that reads them ships. Nothing is mandatory either: the admin's handler sends only the values that differ for the calling user, in one flat JSON object. That object goes out as `200 OK` with `Content-Type: application/json` and a CORS header allowing `https://pivot.claude.ai`. Together these rules define the response of the bootstrap endpoint, the per-user config service that an admin hosts.